To choose a table correctly, an analytics agent needs its grain (what a row stands for), its scope and exclusions, and guidance on when to use it, when not to, which keys join it and which filters are required. It also helps to know the mistakes a senior analyst would flag and which nearby domain doc handles an adjacent question. Anthropic's data team covers these needs in three parts of its "[Domain] Tables" reference-doc template from June 3, 2026: a short per-table section under Key Tables, a Gotchas list of wrong-answer modes, and Cross-References.